**Q: How do I see when a Claude Platform workspace got archived, and which one it was?**

Query the Compliance API activity feed for the type `platform_workspace_archived`, which records that a workspace was archived:

```
GET /v1/compliance/activities?activity_types[]=platform_workspace_archived
```

The `workspace_id` field of each result holds the tagged ID of the archived workspace. Workspace IDs look like "wrkspc_01HX...". The activity has no name field, so match on the ID. It also includes an `actor`, plus the optional `created_at`, `id`, `organization_id` and `organization_uuid` fields. The feed is paginated, and a page can hold fewer than `limit` activities while `has_more` is `true`, so keep paging until `has_more` is `false`.